# Worked Example: A Compliance API Message from a Chat with `deleted_at` Set

Suppose a developer is writing code that reads one chat's messages through Anthropic's Compliance API, and the chat in question has its `deleted_at` field set. Three steps show what to call and what to expect.

**Step 1: Choose the endpoint.** Message history and file metadata for a specific chat come from the "Get chat messages" endpoint. The developer puts the chat's identifier in place of `claude_chat_id` and sends a GET request:

```
GET /v1/compliance/apps/chats/{claude_chat_id}/messages
```

**Step 2: Identify the unit being parsed.** The documented object is `MessageListResponse`, which stands for a single message in a chat conversation. Parsing code written against this object is handling one message, even though the type's name mentions a list.

**Step 3: Apply the `deleted_at` rule.** Because this chat's `deleted_at` is set, four fields of the message have fixed values. The fragment below shows only those four fields:

```json
{
  "content": [],
  "files": null,
  "generated_files": null,
  "artifacts": null
}
```

A loop over `content` runs zero times here, since the value is an empty list. The fields `files`, `generated_files` and `artifacts` need different handling, because each of them is null rather than an empty list, so the code should check for null before trying to read anything from them. The condition that produces these values is on the chat: it is the chat's `deleted_at` that is set, and the effect appears in the message object.